**Q: I'm testing our Enterprise Admin Console rollout with two people. One clicked Restart and just got the normal Claude Desktop. The other can't log in because it says the browser couldn't be verified. What did I miss?**

These problems have different fixes.

For the user who sees standard Claude Desktop after clicking **Restart**, check that you saved the **Connection** page under **Organization settings > Desktop 3P**. Then ask the user to quit and reopen the app, and to restart when prompted.

For the sign-in message that the browser couldn't be verified, allow these hosts on your network:

- `captcha.claudeusercontent.com`
- `hcaptcha.com`
- `*.hcaptcha.com`

All three are among the hosts that devices need to reach when a user signs in.